At the `xhigh` effort level with adaptive thinking, Claude Sonnet 5.5 reaches its highest accuracy on tasks that need a few steps of reasoning and return JSON through structured outputs, the Claude API feature that matches response text to a schema. No system prompt line such as "Think the problem through before you answer." is required for that result. The cost is output tokens, which run higher at `xhigh` than at `high`.